Mock servers stand in for outside services in the test suite of a board-game rules assistant. The developer has just adopted Claude Models on Google Cloud (Anthropic managed), the offering in which Anthropic operates the Claude API through a Google Cloud project, and needs a rule for intercepting its calls.

Three properties describe those request URLs:

- The host is `claude.googleapis.com`.
- The URL includes the workspace ID.
- The URL ends in a Claude API path, such as `.../invoke/v1/messages`.

The mock can match on the host and that ending, and it must allow for the workspace ID in the URL. A rule written for `api.anthropic.com` won't catch this traffic, since calls to that host with an API key use neither Google Cloud offering. A rule for `aiplatform.googleapis.com` won't either, because that host belongs to Claude Models on Google Cloud (Google managed).